An existing import of an Anthropic SDK in your project, or a request such as "help me add batch processing with the Claude API", causes Claude Code to bring in Claude API reference material with no command from you. Either trigger is sufficient. What activates is the bundled `claude-api` Agent Skill, and a developer who prefers to start it explicitly can type `/claude-api`.